**Q: I put `*.example.com` in the hosts of my Claude Tag Bundle rule and assumed that includes plain `example.com`. Does it?**

It does not. In a Bundle Domain, the network rule that allows or blocks requests in the sessions that can use a Bundle, each entry of `match.hosts` takes one of two forms: a hostname, or `*.` followed by a domain. The wildcard form covers the hosts under that domain and leaves out the domain itself, so `*.example.com` does not cover `example.com`.

To cover both, list both entries when you call the Claude API's beta Create Bundle Domain endpoint, `POST /v1/organizations/claude_tag/bundles/{bundle_id}/domains`:

```json
{
  "action": {"type": "allow"},
  "match": {"hosts": ["example.com", "*.example.com"]}
}
```